**Why did the agent go quiet?**

Jonas runs overnight code maintenance through Managed Agents sessions. Some mornings a session has gone idle with the work undone, and his Ruby monitor reads the last message text to guess whether the request was declined or the repository caused trouble.

Version 1.75.0 (2026-09-30) of the Anthropic Ruby SDK gave him structured signals for both cases. Managed Agents session idle events gained a refusal stop reason and `stop_details`. Managed Agents session errors gained repository error types.

After upgrading to 1.75.0 or later, Jonas changes his monitor in two places. When a session idle event arrives, it checks whether the stop reason is a refusal and logs `stop_details`. When a session error arrives, it checks for the repository error types and routes those to whoever maintains the repository setup.